An analyst has to evaluate forty versions of a motor mount that a colleague generated, and she needs one record telling her which version is which and where each model lives. That record is the variant manifest, produced in Step 6 of the design-space-explore skill in Anthropic's Claude for Manufacturing plugin. The manifest follows the contract in `shared/contracts/variant-manifest.md` and takes exactly the shape that the `trade-study-report` skill consumes. It records the parameters that were varied and the result of the parametric check, which tests whether those parameters actually drive the model's geometry. It then has one row per variant holding the variant's ID, its parameter values, its computed properties, its status and its document reference. With those references she can trace any row back to the Autodesk Fusion document it describes.